**Q: I've been assuming the Zoom Video SDK command channel guarantees delivery as long as I stay under whatever the rate cap is. Is that right, and what are the limits?**

No, delivery is not guaranteed. According to the Windows example in the Zoom plugin from Anthropic's knowledge-work-plugins repository, the command channel, which carries custom data between session participants, is best effort, and the example lists that as a limitation of its own alongside the rate and size limits. The maximum message rate is 60 messages per second. The maximum message size is given as about 1KB, and that figure is a recommendation. Staying within 60 messages per second and roughly 1KB per message respects the stated limits, but the reliability remains "Best effort (not guaranteed)".